**A queue outage that never happened**

A reliability engineer browsing Anthropic's oncall-kit repository on GitHub opens a chat thread about a frozen queue and wonders whether to cite it in a talk on real outages. The file is `test-fixtures/corpus/threads/INC-2032.md`, and its heading settles the question:

```
# INC-2032 — 2026-06-29 (FICTIONAL — test fixture)
```

The thread belongs to a test-fixture corpus, a set of sample incident threads kept under `test-fixtures/corpus/threads/`. In it, an `mq-stall` alert fires, and Priya Shah reports the root cause as "queue frozen: stale lease after coordinator deploy" and the fix as "cleared lease". The incident, the person and those details are all made-up sample data. The engineer should therefore leave INC-2032 off any list of real events, and describe it as a fictional fixture if the talk mentions it.